Individual developers cannot control API optimizations like prompt caching, so a subscription is the simpler choice for day-to-day development. Kashyap Coimbatore Murali makes this argument in his guide to measuring the return on a Claude Code investment. For people who use Claude Code regularly, he concludes that the option whose cost is often more predictable than pay-per-token API billing is a Max subscription.